**Q: Claude Platform on AWS: how do auth and audit logs work?**

Authentication on the Claude Platform on AWS runs through AWS IAM, and audit logging runs through CloudTrail. Customers use the AWS credentials and IAM policies they already have. Anthropic's stated result, in its May 11, 2026 announcement, is that "teams stay within the tools and permissions they already manage." These AWS mechanisms cover access and auditing, but the service itself is operated by Anthropic, and its data is processed outside the AWS boundary. On Claude on Amazon Bedrock, the other route for AWS customers, AWS is the data processor.